**Decision guide: experiment tracking or GenAI tracing in the Domino Data Lab plugin for Claude**

The Domino Data Lab plugin in the Claude marketplace supports both experiment tracking and GenAI tracing, with a separate command for each. The choice depends on the kind of project.

**If the project is traditional ML,** use `/domino-experiment-setup`. This command sets up experiment tracking with MLflow. It configures unique experiment names and auto-logging.

**If the project is an agent or an LLM (large language model) application,** use `/domino-trace-setup`. This command sets up GenAI tracing by adding three things: Domino SDK imports, `@add_tracing` decorators and `DominoRun` context.

**If the project is only beginning,** consider the `domino-setup` agent. It specializes in setting up new Domino projects, environments and configurations, and its description says to use it proactively when starting a new project, configuring experiment tracking or setting up GenAI tracing. It is one of the plugin's three agents, alongside `domino-deploy` for deployments and `domino-debug` for troubleshooting.

**If the application needs an external LLM provider,** the relevant component is `domino-ai-gateway`. It covers access to such providers through Domino AI Gateway, which the plugin's listing calls a secure proxy with centralized API key management, usage monitoring and compliance. OpenAI, AWS Bedrock, Azure OpenAI and Anthropic are among the supported providers.